Getting email into a litigation timeline depends on how the email is stored. Individual .eml messages can be opened directly, as can PDF, .docx and .txt documents. A whole Gmail or Outlook archive is searched by date range together with the counterparty or key terms, but only when an authenticated MCP connector gives access to it; without one, the user has to export the relevant threads into a folder. These reading rules make up part of Step 2, "Pull + read", of the `/chronology` skill in Anthropic's litigation-legal plugin (repository anthropics/claude-for-legal).